Agent session logic is in `agent.py`, Claude SDK client configuration in `client.py`, and the bash command allowlist and validation in `security.py`. Progress tracking utilities are in `progress.py`, prompt loading utilities in `prompts.py`, and Python dependencies in `requirements.txt`. The first session prompt is `prompts/initializer_prompt.md`, the continuation session prompt is `prompts/coding_prompt.md`, and the application specification is `prompts/app_spec.txt`. Together with the main entry point, `autonomous_agent_demo.py`, these files make up the Autonomous Coding Agent Demo in Anthropic's claude-quickstarts repository.